**`FORCE_HYPERLINK=false` and `which` in Claude Code 2.1.314**

`FORCE_HYPERLINK=false` turns hyperlinks off in Claude Code 2.1.314, where earlier it turned them on. The values `no` and `off` got the same correction.

```
FORCE_HYPERLINK=false
```

That version also changed the Bash tool's shell to clear any inherited `which` alias or function, and to stop passing exported `which`/`unsetenv` functions to commands. As a result, `which` is the system command or the zsh builtin.